`tres-wallets-upload` is a skill in the TRES Finance plugin for Claude Code that uploads and onboards multiple on-chain wallets or exchange accounts into TRES. Input comes from a CSV/Excel file or is typed manually. The skill guides the user through wallet type selection, input collection, validation, an editable HTML preview, exchange credential collection, and batched creation via the TRES MCP API. Older docs may refer to it as `wallets-upload-v3`, a legacy alias; `tres-wallets-upload` is the current skill ID.